The `-p` flag runs Claude Code in non-interactive mode, and starting or continuing a conversation with it calls for a prompt. You can pass the prompt as an argument or pipe it on stdin. Two cases let you omit it: a `SessionStart` hook supplies `initialUserMessage`, a string used as the first user message, or you resume a session that has a deferred tool call.

```bash
claude -p --init "your prompt"
echo "your prompt" | claude -p --init
```